**Q: Code intelligence plugin is installed in Claude Code, yet Claude sees no diagnostics. Where do I find out why?**

Two places record the failure when the plugin's language server doesn't start. The first is the **Errors** tab of the `/plugin` panel in your session, which shows the failure together with its reason, for example:

```text
Executable not found in $PATH: "<binary>"
```

The second is the debug log. Run `claude --debug` and open `~/.claude/debug/<session-id>.txt`, where the failure is logged as:

```text
LSP server <name> failed to start: <reason>
```

A missing executable means the language server binary, which you install separately, isn't on the `PATH` of the terminal you start `claude` from. Install it, confirm it's on that `PATH`, and start a new session.